A business rule that a reviewer has disputed should not be treated as settled behavior in a modernization plan. The code-modernization plugin enforces this when it writes the Modernization Brief: verdicts of `wrong` or `discuss` turn a rule into an open question in section 7, carrying the reviewer's note, and they block the phase covering that rule's module. A verdict of `confirmed` is taken as human confirmation. The verdicts come from `RULE_REVIEWS.json` or `RULE_REVIEWS.md`, produced by `/code-modernization:modernize-review`, and the `modernize-brief` command applies them whenever those files are present.